How can a team be confident that its copy of the Compliance API Activity Feed has no gaps? Looking at whether the activity volume seems high enough does not answer the question, because Anthropic's feed volume is not a completeness check. Confidence comes from two mechanisms instead. One is the paginated traversal, which returns every activity at least once when done correctly. The other is the overlap or reconciliation pass that belongs to the window polling pattern.